**I have an access key ID and a secret for AWS. What's the simplest way to store them so Claude Code can reach Amazon Bedrock?**

Run `aws configure` from the AWS CLI and answer its prompts with your access key ID, your secret access key, and a default region:

```bash
aws configure
```

The CLI writes the key into the `default` profile in `~/.aws/credentials`. Claude Code finds AWS credentials through the default AWS SDK credential chain, and that chain reads this file. Keep in mind that this method stores an IAM user's access key, and AWS warns against relying on those keys when you develop purpose-built software or work with real data.